**How to complete "Come up with starting use cases for AI"**

This 5-minute lesson belongs to the Claude Academy course AI Fluency for Scientists (beta). Lessons in that course run 2 to 7 minutes each, and most are hands-on exercises in Claude. This one asks you to think first and open Claude second.

**Step 1: Answer three questions by yourself, before opening Claude.**

1. What takes too long? Look back at last week and name the parts of your work you wish had taken less time.
2. What would you do with more time? Imagine unlimited time and list what you wish you could try.
3. What stays yours? Name the parts you want to keep doing instead of delegating them to AI, perhaps because they need your judgment or because you want your skills to stay sharp.

Your answers fill the matching blanks in the prompts, both in this lesson and in later ones.

**Step 2: Ask Claude to sharpen your answers.** Open claude.ai, start a new chat and send this prompt with the brackets filled in:

```text
I'm a [your role] and my work focuses on [your research area]. I'm deciding what I want to use AI for. Here are my notes.

What takes too long: [what takes too long]
What I would do instead: [what you would do instead]
What I want to keep doing myself: [what you want to keep]

Advise me on how AI can best help me in my work. Think ambitiously, and push my thinking forward.
```

**Step 3: Write your own two-line summary.** After reading Claude's advice, state what you want AI to help with and what you will keep. Save the two lines in the lesson, and keep a separate copy in case you sign out or change browsers. You will need them later in the course to choose experiments.